Samuel has given his pipeline access to Claude, and a second question comes up: which credential does the job present when it talks to GitLab itself? He is about to paste his personal token into the YAML as a shortcut.

Claude Code for GitLab CI/CD, currently in beta, covers this in its manual setup. For GitLab API operations, the job uses `CI_JOB_TOKEN` by default. The alternative is to create a Project Access Token with the `api` scope and store it as a masked variable named `GITLAB_ACCESS_TOKEN`.

Samuel can stay with `CI_JOB_TOKEN`, or create the Project Access Token and save it under that variable name. Either way, this is a separate setup step from provider access, such as the masked `ANTHROPIC_API_KEY` used for the Claude API.